A flight-booking agent on Claude Sonnet 5.5 has four tools: search, hold, book and cancel. Each has six inputs that callers may leave out. The developer wants to add one more skippable input, a seat preference, and none of the tools looks complicated by itself.

All four use strict tool use (`strict: true`), a form of structured outputs on Claude Platform. On Claude Mythos Preview and models numbered 5.5 or lower, a request may contain at most 24 optional parameters, meaning parameters not listed in `required`. The count is a combined total over every strict tool schema and every JSON output schema in the request.

Four tools with six optional parameters each already reach 24, so the seat preference has no room. An optional field in a JSON output schema would draw on the same total. To free a slot, she can move an existing parameter into `required`.